Curious how the pieces fit together, a graduate student named Wen skips the helper script and creates a sandbox by hand from the policy file in the repository. The worker inside is refused on its very first request and on every one after it.

In the `openshell/` demo of anthropics/claude-quickstarts, `policy.yaml` confines each NVIDIA OpenShell sandbox, and its paths contain the placeholders `SESSION_ID` and `ENVIRONMENT_ID`. The demo's `on-work.sh` fills in the two real IDs with `sed` before it runs `sandbox create`. Wen used the file as it is on disk, placeholders still in the paths, so every call that the worker makes gets a 403 with this error, starting with the heartbeat:

```
"error":"policy_denied"
```

For a sandbox created by hand, Wen does what the script does: substitute the session's ID and the environment's ID into the policy first, then create the sandbox.